The `scope_id` filter on the Files API list request finds the files produced by a Claude Managed Agents session when set to that session's ID. Using it requires the `managed-agents-2026-04-01` beta header on the list request. For this reason, SDK and CLI calls go through the `beta` namespace and pass the header explicitly, as in this Python SDK call:

```python
files = client.beta.files.list(scope_id=session.id, betas=["managed-agents-2026-04-01"])
```